**Are `allowed_hosts` and `injection_location` two versions of the same restriction?**

*Both seem to limit how a secret gets used in Claude Managed Agents. I figured I'd pick one and skip the other.*

They answer separate questions on an `environment_variable` vault credential and work independently. Sandbox code holds a placeholder that Anthropic replaces with the real secret on outbound requests. `networking.allowed_hosts` decides which hosts such a substituted request can target. `injection_location`, shaped `{header: bool, body: bool}`, decides which parts of the request receive the secret.

```json
"networking": { "type": "limited", "allowed_hosts": ["api.notion.com"] },
"injection_location": { "header": true, "body": false }
```

One `injection_location` value covers every host on the list. If you add a second host to this credential, it is header-only as well.